After changing the version string on the internet lookup tool, a recipe-finder bot starts failing on every request with HTTP 400. The error message says to set a field that the developer has never used.

The bot moved to `web_search_20260209`, a version of the Claude web search tool where dynamic filtering is the default. Dynamic filtering calls search from inside code execution. The bot's model doesn't support programmatic tool calling, meaning tool calls made from code, and such models must call search directly. Without the setting for that, the API returns a 400 error that tells the developer to set it.

The field is `allowed_callers` on the Messages API tool definition, in JSON:

```json
{
  "type": "web_search_20260209",
  "name": "web_search",
  "allowed_callers": ["direct"]
}
```

The same setting turns dynamic filtering off on `web_search_20260209` and later for anyone who wants direct calls.